Writing scoring criteria from a blank page often works less well than starting from a good example. If you hold a known-good artifact, you can show it to Claude and request an analysis of why it is good. Turning that analysis into markdown criteria produces the rubric that Claude Managed Agents (beta) needs for an outcome, the end result a session iterates toward.